Claude Code restricts how many subagents a session may have running at once, so Claude can reach a point where it has to hold off on launching another. Room opens up again as active subagents complete, and Claude can then start new ones. Setting `CLAUDE_CODE_MAX_CONCURRENT_SUBAGENTS` to a positive whole number gives a different ceiling. The text you see in this situation is `Concurrent subagent limit reached`.